Where control over decisions sits is what tells an AI agent apart from a traditional workflow. If code paths defined ahead of time orchestrate the AI's interactions, the system is a workflow. If the system keeps dynamic control of its own decision-making and changes course in response to intermediate results and feedback from its environment, it is an agent. Anthropic makes this distinction in its guide "Building Effective AI Agents."